Does Tunde, who ships a small desktop recorder under GPLv3, owe his users the code for the libraries that come packaged with their operating system?

GPLv3 excludes "System Libraries" from the code that must accompany an executable. The license text appears in the anthropics/skills repository's `THIRD_PARTY_NOTICES.md`, where it covers FFmpeg 7.0.2. A System Library is anything, other than the work as a whole, that passes two tests. It is included in the normal packaging of a Major Component without being part of that component. It also serves only to enable use of the work with that component, or to implement a Standard Interface whose implementation is publicly available in source code form.

A "Major Component" is a major essential component (kernel, window system and so on) of the operating system the executable runs on, a compiler used to produce the work, or an object code interpreter used to run it.